**Why the eleventh conversation stalls**

To test a customer-support agent for a bike rental company, a developer writes a script that creates ten sessions up front, planning to message them later. He then opens one more session by hand. Its tool call never finishes, although the workers are running.

The Docker Compose stack for self-hosted Claude Managed Agents starts 10 workers, and each worker runs one session's sandbox container at a time. A session takes a free worker when it is created, not when it first receives a message. A session that never gets a message keeps its worker for up to an hour. His ten silent sessions took every worker, so the new session's tool calls wait.

He confirms it by counting containers:

```bash
docker ps --filter label=cma-server.sandbox
```

If 10 are listed, archiving the sessions that he doesn't use frees workers.